"Claude Code for Service Delivery", Anthropic's on-demand webinar with Boris Cherny, features live demonstrations of Claude Code powering real modernization workflows. The example that Anthropic names is the COBOL-to-cloud migration, in which a system written in the COBOL programming language is moved to the cloud. Anthropic describes these as migrations "that compress months into weeks". The demonstrations are part of a session dedicated to professional services delivery teams.